Asked during setup which AI uses his company would refuse outright, a junior counsel at a fitness chain draws a blank. He has never had to list them. The cold-start-interview skill of the ai-governance-legal plugin, in Anthropic's claude-for-legal repository, anticipates a slow answer to its red lines question, which asks for the use case that is an automatic no.

If the user is slow, the skill suggests that Claude probe common categories: biometric data, emotion detection, political/religious inference, fully automated adverse decisions affecting employment or credit, and uses involving children. These are prompts to draw out his company's own position. Whatever he names as a red line feeds /use-case-triage, which checks proposed AI use cases against the list first and flags matches as an automatic stop.